Sofia looks after cloud infrastructure for a publishing house whose Claude workspace uses an encryption key that the company manages itself. Editors report that the manuscript-summary tool is returning HTTP 503, and they ask whether someone switched the key off.

The response from the Claude Messages API (`POST /v1/messages`) has `cmek_key_unreachable` in `error.details.error_code`. It means the workspace's customer-managed encryption key could not be reached. The first step is to retry the request. If the error continues, Sofia checks that the key is available in the company's key management service, or contacts Anthropic support.

A disabled or revoked key produces another code, `cmek_key_disabled` (HTTP 400), where the fix is to re-enable the key and retry. A block by the key management service's network access controls gives `cmek_key_network_blocked` (HTTP 400).